Noor is finishing the repository setup for a warehouse-inventory assistant. With one Claude API resource left to declare, she copies her environment file as a template and plans to keep its `name` and `description` lines.

That template does not fit, because the remaining resource is a vault. For `ant apply`, the `ant` CLI command that syncs resources from files, a vault is a YAML file in `vaults/` with only two possible fields: `display_name` and, optionally, `metadata`. Her `vaults/inventory.yaml` can be one line:

```yaml
display_name: Inventory vault
```

Two conditions apply. Vault files need CLI version 1.34.0 or later, even though `ant apply` itself works from 1.30.0. A vault also has no text field for prose to fill, so if Noor writes it as Markdown and adds explanatory text below the frontmatter, `ant apply` refuses the file.